**Registering a CA that sits on the deployment host**

The CA file of a manually installed MCP tunnel on Claude Platform (research preview) may be on a VM while the Claude Console is open on another machine. Print it with `cat data/ca.crt` and paste the text into the Console. If the file is at hand, an upload with **Choose file** works too, in `.pem`, `.crt` or `.cer` form. Either method removes the **Needs certificate** badge beside the tunnel's name. Both start on the tunnel detail page, by scrolling to **Certificates** and clicking **Add certificate**.